**I've built plenty of agents with ordinary tools. What's Anthropic's argument for putting scripts inside Agent Skills instead?**

Agent Skills, Anthropic's folders of instructions and resources for agents, can include scripts that serve as tools. In its January 22, 2026 article, Anthropic named three problems with traditional tools: some have poorly written instructions, the model can't always modify or extend them, and they often bloat the context window. Code, in Anthropic's view, compares well on these points. It is self-documenting, it is modifiable, and it doesn't need to be in context at all times. When a skill's script is used, it returns only its output.